# Test plan for a migrated Claude Enterprise analytics client

These cases check a client that has moved from the legacy Claude Enterprise usage and cost reports to the Usage and Cost Analytics API (beta, `anthropic-beta: analytics-usage-cost-2026-08-24`). Each one targets behavior that differs from the old endpoints or is easy to get wrong.

**Case 1: misspelled model.** Send a `models[]` value that names no model. Expect the name to match nothing. The legacy reports rejected such a name with a 400 error, so any typo detection that relied on that status code no longer fires.

**Case 2: Claude Tag filter.** Run one request with `products[]=claude-tag` and another with `products[]=claude_tag`. Both spellings are accepted by the filter.

**Case 3: Claude Tag label.** Group by product and inspect the Claude Tag rows. The value should be `"claude_tag"`. A lookup table still keyed on the legacy `"claude-tag"` should fail this test.

**Case 4: users only.** Send `group_by[]=actor&actor_types[]=user_actor`. Expect one row per user, the same granularity as `user_usage_report` and `user_cost_report`.

**Case 5: type filter omitted.** Send `group_by[]=actor` by itself. The client has to cope with rows for non-user identities and with an `actor: null` row, which represents unattributed usage.

**Case 6: deleted users, no actor grouping.** Set `exclude_deleted_users` and leave out `group_by[]=actor`. Expect a 400 error.

**Case 7: deleted users, actor grouping present.** Set `exclude_deleted_users` together with `group_by[]=actor`. Rows for users with `deleted: true` should be gone. Rows for other kinds of identity and rows with `actor: null` should remain, since the parameter drops nothing except deleted users.